**Q: I've got maybe twenty customers and no CRM at all. I'm guessing lead-finder's profiling can still work at that size?**

It can. For an owner with about twenty customers and no CRM, the Ideal Customer Profile method of the lead-finder skill in Anthropic's Small Business plugin still works, but it runs by hand. The procedure is to read the twenty, ask the owner which five they would clone, and find what those five share. Those shared traits feed the profile, which describes what the business's best customers look like. The situation changes below about ten customers: at that point the skill tells Claude to say that no statistical pattern exists yet and to rely on the owner's judgment.